A multi-model Agent Skill, meaning one Skill planned for use with more than one Claude model, needs instructions that work well with every model in the set. The reason is that the amount of detail that suffices can differ between models: text that performs perfectly for Claude Opus might need more detail for Claude Haiku. An author who deploys a document-processing Skill on both should therefore write for both and not tune the wording to Claude Opus alone.